The toolset called `computer_toolset_20260801` is what a request declares to enable computer use on Claude Opus 5.6. On the Claude API, its entry holds only a `type`. Leave out `name` and the display dimensions, and remove the beta header of the earlier version, such as `computer-use-2025-11-24`. In the Python SDK, the call is a plain `client.messages.create`:

```python
client.messages.create(
    model="claude-opus-5-6",
    max_tokens=4096,
    tools=[{"type": "computer_toolset_20260801"}],
    messages=[{"role": "user", "content": "Open the display settings."}],
)
```